Spring traffic at an online plant nursery means several shoppers talk to its garden-advice agent at once. All conversations draw on one shared set of growing notes, and the developer hoped to serve them from a single machine's filesystem.

With Claude Managed Agents in a self-hosted environment, that arrangement fails. A memory store's mount path under `/mnt/memory/` is derived from its name, so two sessions attaching the same store need the same directory. They can't mount it on one host simultaneously, since the SDK worker `EnvironmentWorker` refuses a work item when that path already exists.

Give each session its own sandbox. In the sandbox-per-session pattern, a poller on the host (`ant beta:worker poll --on-work` or the SDK poller) starts a fresh container per claimed work item, which satisfies the rule automatically. Each container runs the Python, TypeScript or Go SDK worker's `handle_item()` / `handleItem()` / `HandleItem()`.